**Running Claude Code in CI on a claude.ai subscription**

A CI job or script can't complete a browser login, yet it can still authenticate Claude Code with your claude.ai account. What it needs is a long-lived OAuth token, valid for one year. Your account must be on a plan that includes Claude Code; Pro, Max, Ultra, Team and Enterprise are examples. You create the token with this command and supply it as `CLAUDE_CODE_OAUTH_TOKEN`, which a `--bare` run won't read:

```bash
claude setup-token
```